Fantasy novelists using a continuity checker want it to compare chapters against their own invented histories, and the developer sees no use for internet lookups in a made-up world. The checker still needs to work with the manuscript files. In Claude Managed Agents, tools are set on the agent, and the agent toolset lets individual tools be switched off by name in `configs`. This TypeScript definition keeps the toolset and disables both web tools:

```ts
const agent = await client.beta.agents.create({
  name: "Continuity Checker",
  model: "claude-opus-5-6",
  system: "You check fantasy manuscripts for contradictions.",
  tools: [{
    type: "agent_toolset_20260401",
    default_config: { permission_policy: { type: "auto" } },
    configs: [
      { name: "web_fetch", enabled: false },
      { name: "web_search", enabled: false },
    ],
  }],
});
```

Searching and fetching are separate tools, so both entries are needed. Sessions then reference this agent by ID.